The control, the value, the date and the written answer all remain when the person who recorded an organization's standing on a security control in claude.ai has their account deleted. Only the account itself disappears from the fields of that Security posture attestation. The person's identity may still be on record elsewhere, because the Activity Feed can store separately who attested, and that entry is untouched by account deletion.